Someone who runs a home lab server sees repeated failed login attempts in his logs, yet his CrowdSec installation raises no alert. He cannot tell whether the logs are being read incorrectly, whether detection is failing, or whether blocking is the broken part.

The CrowdSec skill for Claude, listed in the Claude marketplace, covers this kind of troubleshooting. Its listing names three problem areas: parsing failures, missing alerts and blocking issues. It says these are handled with structured diagnostic steps. Each of his three suspicions corresponds to one of those areas, and the symptom he actually sees is a missing alert.

To start, he describes the problem to Claude in natural language. One of the listing's example prompts matches his case: "Why isn't CrowdSec detecting SSH brute-force attacks?"